Last week Luis, a DevOps engineer at an online retailer, archived the service account for a retired recommendation pipeline. His weekly comparison script now flags that account as having vanished from the workspace roster, and he had planned to write a filter to hide retired accounts himself.

No filter is needed. The Claude API's List Service Account Workspace Members endpoint, `GET /v1/organizations/workspaces/{workspace_id}/service_accounts`, omits memberships of archived service accounts from its results. The disappearance his script noticed follows from the archiving, and the comparison can treat it that way.

The same behavior means this list cannot serve as a record of archived accounts' memberships. It also excludes the implicit default-workspace membership, and it returns 400 if the workspace itself is archived. Luis authenticates with an OAuth access token carrying the `org:admin` scope, because the endpoint does not accept Admin API keys.